How far and which way to scroll are two separate values in the Claude Messages API computer toolset. Distance is a number of "clicks" of the scroll wheel, given as `scroll_amount`. Direction is `"up"`, `"down"`, `"left"` or `"right"`, the values of `ComputerScrollDirection`, given as `scroll_direction`. Together with the optional, nullable `coordinate` and `text`, these make up the object called `ComputerScrollInput`.

```json
{
  "scroll_amount": 2,
  "scroll_direction": "right",
  "coordinate": null,
  "text": null
}
```